**Why a throttled search tool produces no exception**

A Messages API call can complete normally even though a tool inside it was refused for making too many requests. The refusal shows up as `too_many_requests` in a tool-result error within the response body, and Claude (`claude-sonnet-5-5` in the Claude Cookbook's agentic search harness) usually tries again in the sandbox. Staying under model token limits doesn't rule this out, because a different limit is involved: the server-tool rate limit, which is counted separately from tokens and never surfaces as an API error.